`setup.skip: true` may already be present in chart values that you reuse for a new Argo CD Application of a Claude Enterprise MCP tunnel. Switch it to `false` for the first sync. The values belong under `helm.valuesObject` in the Application's `source` block. With the **Your own CA** certificate option, the value goes back to `true` after that first sync, followed by another sync.